When members use the Claude Science plugin inside chat or Cowork, the Claude API's beta cost report may attribute that spend to `chat`, to `cowork`, or to `chat_cowork_unified`, the value for Cowork's features inside claude.ai chat. Anyone tracking Claude Science cost through `/v1/organizations/analytics/cost` grouped by product should therefore expect some of it in those rows. The value in `group.product` that denotes Claude Science itself is `science`.